Liam is tidying up service accounts in his company's Claude organization. For one account, he wants to find out whether any federation rule points at it, and he has only the account's ID, which begins with `svac_`.

List Federation Rules (`GET /v1/organizations/federation_rules`, Claude API beta organization API) exposes that link in each rule's `target` object. In the example response, `target` has `type` set to `"service_account"`, a `service_account_id` with the `svac_` prefix, and a `service_account_name`:

```json
"target": {
  "service_account_id": "svac_01SDCCSbTxrXDpWc1phhtcfK",
  "type": "service_account",
  "service_account_name": "service_account_name"
}
```

Liam lists the rules, follows `next_page` until it is null, and compares each `service_account_id` with his ID. Archived rules appear only with `include_archived=true`. The call takes an OAuth access token with the `org:admin` scope and does not accept Admin API keys.